**Frontmatter and body of the `pdf-processing` Skill**

`name: pdf-processing` opens Anthropic's example of the "high-level guide with references" pattern for Agent Skills. The YAML frontmatter of its `SKILL.md` says what the Skill does and when to use it:

```markdown
---
name: pdf-processing
description: Extracts text and tables from PDF files, fills forms, and merges documents. Use when working with PDF files or when the user mentions PDFs, forms, or document extraction.
---
```

Below the frontmatter come a brief "Quick start" and an "Advanced features" list linking `FORMS.md`, `REFERENCE.md` and `EXAMPLES.md`. Claude loads each of those three files only when it is needed.